**Connector pre-submission checklist (Anthropic directory)**

The connector pre-submission checklist tells authors what Anthropic checks on an MCP (Model Context Protocol) connector submitted to its directory. It covers tool design, prompt-injection patterns, and functional quality, and it is arranged around the most common reasons for rejection so that authors can correct them before submitting. The full legal text behind its criteria is the Anthropic Software Directory Policy, at https://support.claude.com/en/articles/13145358-anthropic-software-directory-policy. This checklist is for connectors. Anyone submitting a plugin uses the separate plugin pre-submission checklist instead.